**Annotated request log: three pipeline runs against one plugin**

The log below comes from a CI pipeline that publishes an organization-owned plugin in a `manual` marketplace through the Plugins API. That API serves Claude Enterprise organizations only, and the pipeline's Enterprise Admin API key holds `read:plugins` and `write:plugins`. The plugin is pinned, meaning that uploads are stored without being served until the pipeline chooses one. A pin cannot be undone.

*Monday: build 8 passes its scan.*

```
POST /v1/organizations/plugins/{plugin_id}
{"served_version_id": "<build 8's version ID>"}
```

This promotes build 8, and the pipeline saves the ID in its own storage.

*Tuesday: build 9 is blocked by its scan.* Nothing is promoted, yet the log shows Monday's request again with build 8's ID. The repeat does real work, because every successful call sets the pin through the API again and cancels any wait. The ID comes from the pipeline's storage. The plugin's own `served_version_id` field is the wrong place to look, since it might name a version that someone saved in claude.ai. The pin always holds back the pipeline's uploads, but an administrator's save in claude.ai is not always held back.

*Wednesday: build 8 turns out to be faulty.*

```
POST /v1/organizations/plugins/{plugin_id}
{"served_version_id": "<build 7's version ID>"}
```

A rollback has the same shape as a promotion, with an earlier version's ID. The stored ID becomes build 7's.

None of these calls decides who receives the plugin. A plugin created through the API inherits the default installation setting of its marketplace, and that default is `not_available` unless someone has set one. Members can therefore be without the plugin even though a version is served.